The Claude Tag sample gateway in `anthropics/claude-tag-wif-gateway-sample` serves a discovery route and a readiness probe:

```
GET /list-services
GET /
POST /
```

`GET /list-services` lets the agent learn at runtime what the gateway offers, which the README calls "one useful pattern for making a gateway discoverable to the model". The readiness probe at the root answers either `GET /` or `POST /`, and it only confirms that the caller's token is valid and maps to a principal, an identity in the operator's system.